**Pause Deployment on Google Cloud (Anthropic managed)**

Pause Deployment, which pauses a configured agent instance in the Managed Agents beta, is served on Google Cloud (Anthropic managed) at `claude.googleapis.com`. Both the project and the workspace ID are part of the URL path, and a `gcloud` access token is the bearer token:

```bash
curl https://claude.googleapis.com/v1/projects/$ANTHROPIC_GOOGLE_CLOUD_PROJECT/locations/global/workspaces/$ANTHROPIC_GOOGLE_CLOUD_WORKSPACE_ID/invoke/v1/deployments/$DEPLOYMENT_ID/pause \
    -X POST \
    -H 'Content-Length: 0' \
    -H 'anthropic-version: 2026-10-21' \
    -H 'anthropic-beta: managed-agents-2026-04-01' \
    -H "Authorization: Bearer $(gcloud auth application-default print-access-token)"
```